On a whiteboard diagram of a birdwatching app, the developer has marked one box "nothing kept." The box stands for the packaged trip-report instructions he uploaded for Claude and for what happens each time they run. He wrote the label from a guess.

The package is an Agent Skill, a set of instructions, metadata and optional resources that Claude uses automatically when relevant. His label is wrong. Agent Skills is not covered by zero data retention (ZDR) arrangements. Two kinds of data are retained according to Anthropic's standard data retention policy: Skill definitions, here his trip-report package, and Skill execution data from its runs.

An accurate label for the box would read: "Agent Skills: not ZDR-eligible; definitions and execution data retained under Anthropic's standard data retention policy."